The models offered by Claude Code's `/model` picker can be customized in three ways: which ones are listed, what order they come in, and how each is labeled. One setting handles all three, and its name is `modelPicker`. Claude Code takes it from just two sources, the user settings file at `~/.claude/settings.json` and organization-deployed managed settings, so project and local files are the wrong place for it.